**Q: We've got `speed: "fast"` in both our Messages API calls and a Claude Managed Agents config. Upgrading from Claude Opus 5 to Claude Fable 5.2: keep both?**

Keep it in the Messages API calls and take it out of the Claude Managed Agents config. On Claude Opus 5, fast mode is a research preview that needs the `fast-mode-2026-02-01` beta header. Claude Fable 5.2 supports `speed: "fast"` in Messages API requests on the Claude API with no header, and requests that still send the header continue to work. Claude Mythos 5.2 likewise supports fast mode in Messages API requests without it.

Besides Managed Agents, remove `speed: "fast"` whenever the fast mode availability list doesn't include the model you're moving to.